**Q: I'm new to all this and a bit lost in the tool names. Once the Databricks Genie connector is added to Claude, which tool sends my question, and which one gets the answer back?**

Asking and retrieving are handled by different tools in the Databricks Genie connector. A question goes to Genie through either `view_ask` or `genie_ask`. The response is then retrieved with `genie_poll_response`; Genie's answer is grounded in the Genie ontology and carries deep links to the cited Databricks sources. A further tool, `genie_get_query_result`, fetches the full query dataset. The connector's listing on the Claude marketplace describes that last step as something to do "if needed," so it is not part of every question.